**The search of other sessions**

The search is one of two ways that Claude reads a user's other sessions on the device in Claude Desktop on third-party (3P); the list of tasks is the other. Claude can use the search in a chat or in a task. It finds tasks, chats, and archived sessions, and it keeps projects apart. Runs of scheduled tasks don't appear in its results. The search also lets Claude list recent chats and tasks and read one of them.